A sensor-log analyser for greenhouses works only on files that growers upload. Its developer wants the agent to have its built-in tools, and the job never calls for searching or fetching web pages.

Claude Managed Agents handles this in the configuration of `agent_toolset_20260401`, the built-in toolset. The `default_config` field enables tools by default and sets the `auto` permission policy. The `configs` array then turns off `web_fetch` and `web_search` by name. In the TypeScript SDK's beta namespace:

```typescript
const agent = await client.beta.agents.create({
  name: "Log Analyser",
  model: "claude-opus-5-6",
  tools: [
    {
      type: "agent_toolset_20260401",
      default_config: { enabled: true, permission_policy: { type: "auto" } },
      configs: [
        { name: "web_fetch", enabled: false },
        { name: "web_search", enabled: false },
      ],
    },
  ],
});
```

Under `auto`, a tool call can pause for approval, which the app answers with a `user.tool_confirmation` event. When nobody is watching the run, the answer should be `deny`. A web tool gets `enabled: true` only when the job needs the web.